**`client.messages.create` with `tools` and an image (Claude API, Python)**

`client.messages.create` sends the request in the Claude Cookbook's vision-with-tools recipe, with four arguments. `model` receives `MODEL_NAME`, which is `"claude-opus-5-5"`, and `max_tokens` is 4096. `messages` receives `message_list`, the user message containing the nutrition label image and the prompt. `tools` receives a list holding `nutrition_tool`, the dictionary that defines the custom `print_nutrition_info` tool.

```python
from anthropic import Anthropic

client = Anthropic()
MODEL_NAME = "claude-opus-5-5"

response = client.messages.create(
    model=MODEL_NAME, max_tokens=4096, messages=message_list, tools=[nutrition_tool]
)
```